**Briefing: keys, workspaces and credentials in Claude Managed Agents**

Several problems listed by launch-your-agent, Anthropic's Claude Code skill for building on Claude Managed Agents, trace back to an API key or a stored credential.

*The key is not accepted.* The skill keeps the Anthropic API key in a local `.env` file. It reads a 401 or 403 as a sign that the key is absent from that file, was mistyped, or has a billing issue behind it. Its remedy is to repair `.env`, load it again and retry a single time:

```bash
set -a; source .env; set +a
```

*The key belongs to another workspace.* Objects live in the workspace of the API key that created them, while the Console at platform.claude.com displays only the workspace currently selected. A founder who cannot find an object should open Settings → API Keys, locate the key, switch to its workspace and then open Managed Agents.

*Links need that same workspace.* Console URLs contain a `<workspace>` segment. Until the real value is known, the skill has Claude fill it with `default`, which works when the key is in the default workspace, and otherwise add a single reminder to change workspaces with the picker. After the founder pastes any Console URL, Claude takes the workspace ID from it for all later links.

*A vault credential targets the wrong server.* A vault stores credentials that a session can use, including credentials for MCP servers. Authentication fails when the credential's `mcp_server_url` and the agent's `mcp_servers[].url` name different servers. Letter case and a trailing slash do not count as differences, but a changed path, subdomain or non-default port does.